Before building an app around incremental output, confirm that the chosen Claude model ID is supported. Two Haiku models qualify: `claude-haiku-4-5-20251001` and `claude-haiku-5-5`. Fable has three: `claude-fable-5`, `claude-fable-5-1`, and `claude-fable-5-2`. Mythos has four, namely `claude-mythos-preview`, `claude-mythos-5`, `claude-mythos-5-1`, and `claude-mythos-5-2`. Sonnet also has four: `claude-sonnet-4-6`, `claude-sonnet-5`, `claude-sonnet-5-5`, and `claude-sonnet-5-6`. Opus has seven: `claude-opus-4-5-20251101`, `claude-opus-4-6`, `claude-opus-4-7`, `claude-opus-4-8`, `claude-opus-5`, `claude-opus-5-5`, and `claude-opus-5-6`. Together these are the supported models for Messages API streaming.